**`cache_creation_input_tokens` vs. `cache_read_input_tokens`?**

*Both appear in my Claude API usage data. What's the difference?*

One counts writes and the other counts reads. With prompt caching, a cache breakpoint marks where the cacheable part of your prompt ends, and both fields describe tokens that sit before it.

`cache_creation_input_tokens` is the number of tokens written to the cache when the request creates a new entry. These tokens are being cached right now. `cache_read_input_tokens` is the number retrieved from the cache for this request, meaning tokens that were already cached.

Suppose a request reuses 100,000 cached tokens and caches nothing new. It reports `cache_read_input_tokens` of 100,000 and `cache_creation_input_tokens` of 0. Tokens after the last breakpoint belong to neither field and appear in `input_tokens`.